A QA lead is sizing a test plan and wants to know how many operations her team must cover for one new area of the Claude platform.

The Tunnels API reference documents ten endpoints. Six act on tunnels: create, get, list, archive, reveal token and rotate token.

```
POST /v1/tunnels
GET  /v1/tunnels/{tunnel_id}
GET  /v1/tunnels
POST /v1/tunnels/{tunnel_id}/archive
POST /v1/tunnels/{tunnel_id}/reveal_token
POST /v1/tunnels/{tunnel_id}/rotate_token
```

Four act on tunnel certificates: create, get, list and archive.

```
POST /v1/tunnels/{tunnel_id}/certificates
GET  /v1/tunnels/{tunnel_id}/certificates/{certificate_id}
GET  /v1/tunnels/{tunnel_id}/certificates
POST /v1/tunnels/{tunnel_id}/certificates/{certificate_id}/archive
```

All ten are in research preview and require the `anthropic-beta: mcp-tunnels-2026-06-22` header, so every test request has to send it. Because the Tunnels API may change without a deprecation period, her tests may need updating when it does.